**`MCP_INSPECTOR_API_TOKEN` in Docker**

`MCP_INSPECTOR_API_TOKEN` is the environment variable that pins the session token of the MCP Inspector, the tool for examining Model Context Protocol (MCP) servers. For the Docker image, pass it to `docker run` with `-e`, replacing `<value>` with the token to use:

```bash
docker run --rm -p 127.0.0.1:6274:6274 \
  -e MCP_INSPECTOR_API_TOKEN=<value> \
  ghcr.io/modelcontextprotocol/inspector
```

Pinning is optional. The alternative is to leave the variable out and read the session token from the container logs.